**What should the entrypoint of my per-session image be, now that my self-hosted Claude Managed Agents sessions attach memory stores?**

Make it the SDK worker. `ant beta:worker run` won't do, because the `ant` CLI worker doesn't mount memory stores; that takes the Python, TypeScript or Go SDK. The entrypoint constructs `EnvironmentWorker` and calls `handle_item()`, which services one already-claimed work item. It takes no arguments here, since the forwarded `ANTHROPIC_*` variables carry the session, work and environment IDs. In Python:

```python
from anthropic import AsyncAnthropic
from anthropic.lib.environments import EnvironmentWorker


async def main() -> None:
    async with AsyncAnthropic() as client:
        await EnvironmentWorker(client, workdir="/workspace").handle_item()
```

Add signal-to-cancellation wiring before production use, so a stopped container still uploads. The poller that claims work, either `ant beta:worker poll --on-work` or the SDK poller, remains on the host.